**Q: I'm building a little review screen for spend limit increase requests that are still waiting on a decision. It would be nice to show the requester's spending next to each one. Does the Claude API list call give me anything for that?**

Yes. When you call the List Spend Limit Increase Requests endpoint, `GET /v1/organizations/spend_limit_increase_requests`, each pending request carries a `spend_summary` object for the person who made the request, and that summary is live. The example `spend_summary` in the API reference includes fields such as `amount`, `currency`, `period` and `period_to_date_spend`. For a review screen, filter with `status[]=pending` so that you get only the undecided requests, then read `spend_summary` from each entry in the `data` array.